`2023-01-01`, `2023-06-01`, and `2026-10-21` are the Claude API's versions, listed from oldest to newest. Each name is a date, and it is the value that goes in the `anthropic-version` request header. The first, `2023-01-01`, was the initial release. `2023-06-01` came second, and `2026-10-21` is the most recent of the three. Anthropic's recommendation is to be on the latest version whenever possible.